The weekly usage report for a podcast show-notes generator contains a line nobody can explain: short-lived cache writes. Every caching marker in the codebase asks for one hour, and a search for a forgotten marker turns up nothing.

The generator uses web fetch to read guests' websites, and that is the origin. In a Claude API request with at least one `cache_control` marker, the API automatically adds a cache breakpoint to the result of a server tool (web search, web fetch or code execution, for example) before continuing the agentic loop. That breakpoint always has the default 5-minute TTL, independent of the developer's own TTL settings.

Its writes are reported in the response's `usage` object under `cache_creation.ephemeral_5m_input_tokens`. The report should treat a nonzero value there as expected whenever server tools ran, even though each developer-set `cache_control` uses a 1-hour TTL.